# From a personal plugin to a directory listing

A Claude plugin packages skills, commands, and connectors. In claude.ai and the Claude desktop app, the **Create with Claude** option in the plugins **Add** menu lets you describe a task in conversation and save the plugin that Claude assembles. A plugin made this way lives on your account. On a Team or Enterprise plan you can share it with specific people or with your whole organization, but saving it doesn't make it a directory listing.

The reason lies in where the directory looks. Anthropic's plugin directory reads plugins from a GitHub repository. A plugin that exists only on your account has no repository for the directory to read, so it can't be submitted as it is.

Getting it listed doesn't mean rebuilding it by hand. The files come from the conversation in which Claude made the plugin, and once you have them the plugin goes through the normal submission route for directory plugins.

The work divides into three steps:

1. **Ask for a folder.** Return to the original conversation and have Claude give you the plugin as a folder.
2. **Check the manifest and README.** The manifest is the `plugin.json` file inside that folder.
3. **Push and submit.** Put the folder in a GitHub repository, then follow the standard plugin submission process.

The third step carries one condition: the GitHub repository must be public. The order is also fixed in a practical sense, because the review in step two happens on the files before they are pushed, and submission comes only after the push.